Having written a TypeScript type, a JSON description and hand-made checks for the same tool arguments, Viktor, a developer at a freight broker, is tired of keeping three copies in step. In v2 of the MCP TypeScript SDK a single definition does all three jobs. A tool's `inputSchema` is an object schema from the Zod library: `z.object({...})`, or `z.strictObject({...})` when unknown arguments should be rejected.

```typescript
inputSchema: z.object({ name: z.string().describe("Who to greet") })
```

From that one schema the SDK derives the JSON Schema that clients see, validates arguments before the handler runs, and infers the handler's argument types. A handler written as `async ({ name }) => ...` needs no type annotation. The mcp-builder skill's Node/TypeScript v2 guide also says not to use v1's raw shape, such as `inputSchema: { q: z.string() }`, in a v2 server.